Spend is one of the five sections in the new Organization settings menu that Claude is bringing to Team and Enterprise plans. It holds two pages named Billing and Usage. Selecting Spend in the menu reveals them, with the usual limit that a person sees only the pages they had before the new menu arrived.